**Q: The Zoom plugin's Unreal map only captured one API reference page, right? Or am I misreading it?**

You read it correctly. The Unreal Reference Map, a file in the Zoom plugin for Claude in Anthropic's knowledge-work-plugins repository, recorded a "Crawl Coverage Snapshot" counting the Zoom pages that were captured for the Meeting SDK for Unreal. It listed `6` docs pages and `1` API reference page.

The map explains the low API count in a short note: that one page is a "single consolidated mapping page". Both figures are a snapshot of what the crawl captured when it was recorded.